**Changing the port on our `[::1]` dev redirect is harmless on a live Linked billing app, right? It's not even a real domain.**

It skips one check, but it isn't harmless. Redirect URIs on `localhost`, `127.0.0.1`, or `[::1]` count as local for a Linked billing app (Claude Platform OAuth, in beta). They don't have to be on the homepage's domain, and the Claude Console doesn't check them when you change a live app. Editing one still sends the app to Anthropic for review, though. Until the change is approved, only people on the **Test users** list can make new connections, while customers who already linked stay linked. The exception is an organization with invoiced billing, where no change to a live app starts a review.